**Our finance team wants gross margin by channel and none of Fulfil's built-in reports show it. Is Claude stuck with those reports when it uses the Fulfil connector?**

It isn't limited to them. The Fulfil connector lets Claude run SQL against the Fulfil data warehouse for questions that the standard reports don't answer, and the example in Fulfil's Claude marketplace listing is the one your team is after: gross margin by channel over the last four quarters. These SQL queries are read-only, so they retrieve data for analysis and do not modify it. The connector's tools include `query_data_warehouse`, `discover_tables` and `get_table_schema`.